**Q: A colleague at another agency makes slide decks in Claude Desktop, but I see nothing like that in mine. We're both on Claude for Government. Isn't it on for everybody?**

No. Design and Slides, the features that let Claude create designs and slide decks in Claude Desktop for Claude for Government, are off until your administrators turn them on, so one organization can have them while another doesn't. Check two things. First, your app version: Design and Slides require Claude Desktop 6.6395.0 or later. Second, ask your administrators whether they have turned the features on for you. Both features are in beta.